The developer at a comic book shop keeps a personal API key exported in every shell for quick experiments. Tonight she is restoring the database of the shop's pull-list agents on Docker Compose, and her usual terminal is the wrong place to do it.

In self-hosted Claude Managed Agents, Compose passes `ANTHROPIC_API_KEY`, `ANTHROPIC_AUTH_TOKEN`, and `ANTHROPIC_BASE_URL` to the `cma-server` service. Start that service from a terminal where none of the three is set. If `COMPOSE_FILE` was exported for the stack, export it in this terminal too.

One more variable can interfere. `CMA_SANDBOX_WORKSPACE_KEEP`, the workspace retention setting that goes to `0` during a restore, overrides `.env` when it's exported in a terminal. In that case, note the exported value as the usual one and unset it in the restore terminal, which is also where sandboxes are later started.